**I'm new to this and a bit nervous. Where does my code go when I use an AI coding agent, and can it just edit files without asking me?**

Anthropic's Code Modernization Playbook addresses both worries under "secure by design," its term for the security an enterprise should expect from an agentic coding tool. On the first, it describes enterprise-grade security as code and queries going directly to AI models through encrypted APIs, without passing through intermediary servers. On the second, it says tools demonstrate their work transparently: they show the changes they plan to make and request approval before modifying code. The playbook presents these as qualities to look for when choosing a solution, so confirm them for whichever tool you evaluate.